**My understanding is that the Synapse.org plugin lets me check what a dataset holds without pulling it down first. Have I got that correct?**

Yes. The Synapse.org listing in the Claude marketplace says the plugin helps you "understand what datasets contain before you download." It offers two ways to do so. First, you can navigate project hierarchies in Synapse, moving through the way a research project's contents are organized. Second, you can get detailed metadata, the descriptive information about a dataset, along with its provenance, the record of where it came from. With the hierarchy, the metadata and the provenance in view, you can judge a dataset's contents ahead of any download.